A developer looking for the browser members that deal with the page, the console, the network or the screen in a Claude Messages API request will find these names: `read_page`, `get_page_text`, `find`, `read_network`, `read_console`, `zoom` and `screenshot`. None is declared as a standalone tool. All seven are members of the browser toolset, a single nameless `tools` entry of type `browser_toolset_20260801`, and each takes overrides under its own key in that entry's `configs`.